Ahead of a reorder meeting, a supply planner at a home office brand has two questions: what condition the stock is in, and what it is worth. He already uses Claude and asks whether it can reach stock data from the company's seller software.

Two tools in the Helium 10 plugin for Claude have inventory in their names. One is `get_fba_inventory_health_status`, named for the health status of FBA inventory, and the other is `get_inventory_values`, named for inventory values. They appear in the tool list on the plugin's Claude marketplace listing, next to tools for keywords, ads, listings and profit and loss. The listing says the plugin gives access to Helium 10 data directly in Claude without exporting a file. His company needs an active Helium 10 Diamond plan, since accounts on lower tiers are not supported.